**Decision guide: where does this note belong in a CLAUDE.md setup?**

CLAUDE.md files give Claude Code context about a project. The claude-md-improver skill, part of the CLAUDE.md Management plugin in Anthropic's claude-plugins-official repository, offers advice that can be read as two decisions: first the file, then the heading.

**Decision 1: Which file?**

- If the note is a personal preference that the team does not share, the skill recommends `.claude.local.md`, and that file should be added to `.gitignore`.
- If the note is a user-wide preference that applies across all projects, it belongs in `~/.claude/CLAUDE.md`, the global defaults file.
- If the note is primary project context for the whole team, the skill's file table points to `./CLAUDE.md`, which is checked into git.

**Decision 2: Which heading?**

The skill recommends eight headings for a CLAUDE.md file: Commands, Architecture, Key Files, Code Style, Environment, Testing, Gotchas and Workflow. The last four can be chosen by asking what the note describes:

| The note describes... | Put it under |
|---|---|
| A required variable or a setup step | Environment |
| A test command or a testing pattern | Testing |
| A quirk or a common mistake | Gotchas |
| When to do what | Workflow |

**Decision 3: Is the heading needed at all?**

The skill attaches a condition to its list: "use only what's relevant." The eight headings are options, so a project with nothing to record under one of them can leave it out.